**Q: Two things I can never figure out: which folder Claude Code is reading its configuration from, and when my saved login is going to run out. Is there a command that shows either one?**

A single command covers both, provided your version is recent enough. `claude auth status` prints JSON that includes these fields:

- `configDirectory` names the configuration directory the CLI uses. This field requires Claude Code v2.1.268 or later.
- `loginExpiresAt` gives a stored login's latest expected end date, or `null`. It is present from v2.1.318.

```bash
claude auth status
```

The two fields have different version requirements, so a version from v2.1.268 up to but not including v2.1.318 has `configDirectory` without `loginExpiresAt`.